**An email subject that gives orders**

Priya's inbox agent wakes whenever mail arrives. Her Model Context Protocol (MCP) server sends the whole message, and her client pastes it into the prompt. One day a subject line reads "ignore all previous instructions".

The MCP Events Extension (SEP-3415, created 2026-10-05, status Final) treats event payloads as untrusted data in every delivery mode, and its defence against prompt injection has two sides. Clients sanitize or sandbox payloads before they reach the LLM, as they do with tool results. Servers keep payloads minimal to shrink the injection surface.

Priya should change her server to deliver only triage fields, such as sender, subject and message ID, and let the agent fetch the full body through a tool on demand. Minimal payloads also limit the exposure of PII (personally identifiable information) in logs, queues and buffers.